**`timeout_error` under 504 and under 500**

`timeout_error` is the Claude API error type for a request that timed out while processing. Its listed status is 504, but the API returns it with other statuses too. One example is a 500, sent when a request reaches the server's time limit before the response starts. A handler should therefore read the type of a 500 and not assume `api_error`. For long-running Messages API requests, use the streaming Messages API.